The `daily-production-report` skill in Anthropic's Claude for Manufacturing plugin names three metrics for itself: OEE visibility, supervisor hours, and downtime and scrap cost visibility. OEE here is shown as availability, performance and quality. Step 5 of the skill supports the cost metric by pricing both downtime and scrap on every run, not only when a breakdown diagnosis fed in.